At a game studio, Claude Code will not start on the pilot laptop that received a new company policy. Tomás, the IT technician, had changed just one thing: the list of API providers the studio permits.

The key he edited is `allowedProviders` in Claude Code's managed settings, the organization-wide policy placed on each developer's machine. If its value is present but invalid, Claude Code enforces it as an empty allowlist until someone fixes it. Every API provider is then refused, and Claude Code doesn't start on the machine.

A smaller mistake has a smaller effect. When only an individual entry isn't a known provider name, Claude Code drops that entry, reports it, and enforces the rest of the list.

Tomás repairs the value in the laptop's policy file, `C:\Program Files\ClaudeCode\managed-settings.json` on Windows, before rolling it out to the remaining machines.